A watch, the ongoing pull request work that Claude Code's `/ship` or `/steward` starts, acts on your own comments plus those of certain people, depending on the host:

- **GitHub**: people with write access, and Claude's bot on github.com
- **GitLab**: people with the Developer role or higher
- **Bitbucket**: default reviewers, and on Data Center, people who can push
- **Azure DevOps**: people that a branch policy names individually as required reviewers

On bitbucket.org and Azure DevOps, Claude can skip teammates' comments; in a private repository you can allow them.